A backend developer at a bike-sharing startup is planning a small browser tool where teammates pick from a known list of request types and switch a few extras on or off. He wonders which kind of input suits each choice.

The Playground plugin for Claude Code creates playgrounds, single-file HTML explorers with controls, a live preview and a copyable prompt. Its data-explorer template matches control types to the decision being made.

When the user selects from available items, the template recommends clickable cards or chips. Its examples are table names, columns and HTTP methods. When a feature is simply on or off, it recommends a toggle, with "show descriptions" and "include header" as examples.

In his tool, the HTTP methods would therefore appear as clickable cards or chips, and a setting such as "show descriptions" would be a toggle.